A real-estate startup generates listing descriptions with Claude in Microsoft Foundry. An agent reports that a batch of descriptions failed about three weeks ago, but the developer's logs are wiped every five days, so nothing from that period survives.

For Claude in Microsoft Foundry, Anthropic recommends logging activity on at least a 30-day rolling basis. The stated purposes are understanding usage patterns and investigating potential issues. A rolling window of that length would still have held the three-week-old failures. Thirty days is the minimum of the recommendation, so a longer window also meets it.

The developer sets up logging in the startup's Azure subscription, where Azure's logging services are configured, and keeps at least the last 30 days. Azure Log Analytics can then query and analyze the request/response logs when the next report comes in.